**Greet Command (demo plugin, claude-agent-sdk-python)**

The Greet Command is a custom command that belongs to an example plugin in the GitHub repository `anthropics/claude-agent-sdk-python`, the home of the Claude Agent SDK for Python. Its definition is a Markdown file at `examples/plugins/demo-plugin/commands/greet.md`. The file has a heading and a one-line description, followed by written instructions on what to say to the user who runs the command. The heading and description read:

```markdown
# Greet Command

This is a custom greeting command from the demo plugin.
```